A plant nursery's care-tips app needs a Claude capability that is available only when the model runs on Anthropic's infrastructure. Its developer sees one catalog entry for the model in Azure's portal, with no Anthropic variant, and figures the quick one-click route will ask about it.

That route won't ask. In the new Foundry portal for Claude in Microsoft Foundry, **Deploy** followed by **Default settings** automatically configures the deployment as Hosted on Azure whenever the model is available in both hosting options. The catalog also shows each model just once, however many options it supports.

To choose, the developer selects **Deploy**, then **Custom settings**, expands **Model version settings**, opens the **Model version** dropdown, and picks the version labeled with the wanted hosting option, here Hosted on Anthropic. That dropdown is the setting that determines hosting.